# Decision guide: `always_ask` or `always_allow` for bash in Claude Managed Agents

A permission policy determines whether a Claude Managed Agents session runs a tool call straight away or stops for approval. The README of Anthropic's assistant-ui quickstart, a spreadsheet analyst in a browser chat, advises matching that policy to the surface, meaning the place where the agent is used.

**Is a human at a keyboard to answer?** Then `always_ask` fits, and it is the quickstart's choice for `bash`.

**Is the deployment scheduled or headless?** Then use `always_allow`, or turn bash off. Under `always_ask` the session would park forever, waiting for a click that never comes.

The question falls to the developer because of how the README divides the work. Managed Agents supplies the session (a durable place to think, a code sandbox, a loop that outlasts a closed tab) and asks the developer for the surface. assistant-ui supplies the composer, thread, tool cards and approval gate, and asks for the runtime.

In the quickstart, each structured event has a matching display:

| Session event | What the user sees |
|---|---|
| `agent.message` | streamed text |
| `web_search` result, a structured list of sources | source cards |
| `edit`, an `old_string`/`new_string` pair | a diff |
| `always_ask` tool call, stopped and awaiting a click | the approval gate |

The last row is the one that depends on a person. The quickstart answers it by turning an Allow or Deny click into a `user.tool_confirmation` event whose `tool_use_id` is the tool-use's event id. It batches confirmations into a single send, because sends that race can be rejected while the session resumes. According to the README, the agent receives a denial as the tool's result and adjusts rather than retrying.